**Should my custom Claude Code commands still live in `.claude/commands/`?**

*I set ours up there some time ago and assumed that's still the standard place.*

That path is now the legacy one. It still works, so your existing commands are fine, but skills are the recommended approach in Claude Code. A skill is a reusable workflow defined in a `SKILL.md` file inside its own folder:

```
.claude/skills/<name>/SKILL.md
```

Check the folder into your repository so that the whole team shares it. For deciding what deserves a skill, the Claude Code team at Anthropic uses a simple threshold: anything you do more than once a day should be turned into one.